**Bit confused here. I declared the wait tool, and I assumed Claude would always call `wait` while my slow tool runs. It replied to the user and stopped. Did I misconfigure something?**

That response doesn't point to a misconfiguration. With async tools on the Claude API, Claude can end its turn while a call that you answered with `"status": "running"` is still going. It might do so to answer the user, or to report on one call while another continues. The response has `stop_reason` `end_turn` and no tool call, and it's an ordinary step in the conversation, with work still left to finish. Claude made no `wait` call, so there's none to answer. Your application waits until one of the running calls has a result to send.